Both Compliance API session endpoint families, local (sessions on users' machines) and remote (sessions such as Cowork in the cloud), are read-only. A Claude Enterprise organization can list sessions and fetch transcripts with them, but no call on them deletes a session of either type. Restoring is absent as well. After a remote session is deleted, the remote session endpoints leave it out, and the Compliance API cannot recover its transcript.